**I've been assuming that I need to put the experimental Claude Tag value into `betas` myself before the Bundles data source in Anthropic's Terraform provider will work. Is that right?**

No, you can leave it out. The `anthropic_beta_claude_tag_bundles` data source always sends `experimental-claude-tag-2026-10-21` in the `anthropic-beta` header, whether or not you set anything. Its `betas` argument is optional and takes a List of String. Whatever you list there is added to the header on top of two other sources of values: the always-sent `experimental-claude-tag-2026-10-21`, and the `betas` configured on the provider itself. The argument is for further header values, and it doesn't replace the ones already being sent. The provider, `anthropics/anthropic`, is in public beta, so breaking changes are possible.